Writing a LinkedIn post, drafting one, developing an idea into a draft and editing the result all go to a single skill in TechWolf's Content Studio plugin. The Claude plugin marketplace listing says that this skill should always be used for such LinkedIn content, whereas `brainstorm-linkedin` is not for writing or developing drafts. The one that does the writing is `write-linkedin-post`.